`BetaMonetaryAmount::builder()` constructs the money value behind a Claude Managed Agents (beta) session budget in the Anthropic Rust SDK. Its `.amount(...)` takes a string of cents, not dollars, and `.currency(...)` takes a value such as `BetaCurrency::Usd`. Under that rule "2500" is $25.00 and "500" is $5. The finished value goes into `BetaManagedAgentsBudget::limit` when the session is created, since a budget can't be added later.

```rust
use anthropic::types::beta::{BetaCurrency, BetaMonetaryAmount};

// $25.00
let cap = BetaMonetaryAmount::builder().amount("2500").currency(BetaCurrency::Usd).build();
```